**How to check a Claude for Legal dashboard against its template**

These steps test a finished dashboard against `references/dashboard-template.md` in Anthropic's claude-for-legal repository.

1. **Find the reviewer note.** It must be present as a single block, in the format every other output uses, stating sources, scope, flags and before-relying. A dashboard gets no exemption from this safety metadata.

2. **Count the charts.** One or two is acceptable, and a third is over the limit. The template observes that five charts turn a dashboard into a report, which is harder to read than the table.

3. **Inspect the table.** Confirm that it sorts, filters and is color-coded by severity or status. The columns should be those of the original output, cut down to fit a screen. A "details" or "notes" column belongs at the end, since it is the one that gets truncated.

4. **Trace outside values.** List everything that came from outside the session, including vendor names, matter descriptions, diligence findings, counterparty contract text, open-source package and license fields from third-party manifests, and any string from a user or a VDR (virtual data room). Each must be HTML-escaped before it lands in the document, with `&`, `<`, `>`, `"` and `'` turned into entities in cells, summary lines, chart labels and tooltips. This applies to every dashboard, every time.

5. **Read the JavaScript.** The sorter and filter should assign cell text through `textContent`. Using `innerHTML` for cell text fails the check, and so does a `<script>` block with untrusted strings interpolated into it.

6. **Check URLs.** An untrusted URL may enter `href` or `src` only after a scheme check that accepts `http:`, `https:` or `mailto:` and nothing else.